On first use of the browser side panel, Claude keeps working through a task continuously, checks every action for safety, and stops to ask only when your approval is needed. That behavior is the "Automatically approve" mode, the initial setting of the Claude in Chrome side panel. A user who selects another mode does not have to select it again each time, because the panel carries the selection over to later sessions.